Suppose a Cowork user attaches a spreadsheet, and the organization's AI security server denies the request because of what the file contains. Editing the message would resend the attachment, and **Restart from here** would send the entire message again with no change. Editing suits the case where the denied text is in the user's latest message. For content held in a file or an older message, a user blocked by Inference hooks (Claude Enterprise) selects **New task**.